The `clearance` skill in the `ip-legal` plugin of Anthropic's anthropics/claude-for-legal repository follows a fixed workflow. It reads the practice profile, the user's configuration file, and then runs intake on the mark, goods/services, classes, jurisdictions and visual/stylization. Next come a knockout check for intrinsic bars, a similar-marks search, and a walk through the likelihood-of-confusion factors. It writes a triage memo with the work-product header that fits the user's role, then closes with recommended next steps and, if the role is non-lawyer, a non-lawyer gate.